The field `evaluated_permission` on a custom tool call event tells a client of Claude Managed Agents (beta) what must happen before the tool is touched, so it is the first thing to read. This holds for a Java client handling an `agent.custom_tool_use` event, the event through which the agent calls a custom tool. With the value `ask`, the client confirms the call, and the tool runs only after that. With the value `deny`, the client does not run the tool and sends no answer of any kind, not even a custom tool result.